**Is the hook timeout in milliseconds, and do I set one per callback?**

I'm configuring hooks in the TypeScript Agent SDK and was about to write 30000.

Neither: `timeout` is in seconds, and one value covers all hooks in the same matcher. It belongs to `HookCallbackMatcher`, the hook configuration object:

```typescript
interface HookCallbackMatcher {
  matcher?: string;
  hooks: HookCallback[];
  timeout?: number; // Timeout in seconds for all hooks in this matcher
  onFailure?: "continue" | "block"; // "block" blocks the action when a callback fails
}
```

For thirty seconds, write `timeout: 30`. Only `hooks`, the array of `HookCallback` functions, is required. The `matcher` string, the `timeout` number and `onFailure` can each be omitted.